**Q: Do I have to build my own Claude Skill to generate Word or PowerPoint files?**

You don't. Claude Skills, which are packages of instructions, code and resources for specific tasks, come in two types, and one of them is ready-made. Anthropic-managed Skills are pre-built and maintained by Anthropic. Examples are `xlsx`, `pptx`, `pdf` and `docx`, so `docx` and `pptx` match your case.

In the beta API as of October 2025, a Python SDK call to `client.beta.messages.create()` refers to one through the `container` parameter:

```python
container={
    "skills": [
        {"type": "anthropic", "skill_id": "pptx", "version": "latest"}
    ]
}
```

The code execution tool must be enabled too. The other type, custom Skills, is for workflows that you define yourself.